`BetaOrganizationUser` is the object returned by Update User (`POST /v1/organizations/users/{user_id}`), the Claude API's beta endpoint for changing a member's organization role. The example 200 response has six fields: `id`, `added_at` (a timestamp), `email`, `name`, `role` and `type`, the last set to `"user"`.

```json
{
  "id": "user_01WxYzAbCdEfGhJkMnPqRsTu",
  "added_at": "2024-10-30T23:58:27.427722Z",
  "email": "user@example.com",
  "name": "Jane Doe",
  "role": "admin",
  "type": "user"
}
```